102,400 bytes, or 100 kB, is the largest amount of text that a single memory can hold when it is declared through the Anthropic Terraform provider. The lower end is zero, because passing `""` creates a memory with no text in it. Both rules apply to `content`, the argument of the `anthropic_beta_memory` resource that supplies the document's UTF-8 text.

```terraform
content = "Re-run a failed job once before you investigate; a second failure is not a flake."
```